**Which files do I read before writing the summary paragraph for a hill-climb on my Claude app? Just the newest round's folder, right?**

No, read every round's folder. In the `/claude-api hillclimb` loop, each round gets a `vN/` directory, and two files in it feed the summary: `vN/change.md`, which holds the rationale for that round's change, and `vN/summary.json`, which holds the aggregate results. The paragraph in `narrative.md` is a running executive summary of every harness change so far and its effect, so it draws on all the rationales and all the results.

If you have just scored round 6, that means going back through the earlier `change.md` and `summary.json` files as well as those in `v6/`, then writing one short paragraph that accounts for the full history.